**Q: I switched the `ant` CLI back to my default profile after some org admin work. That wipes the admin credential too, correct?**

Switching profiles deletes nothing. The profile under which you signed in with the `org:admin` scope, the scope that manages a Claude Console organization, still has its credential on disk after you activate another profile.

Decide whether your next admin session needs that credential. If it doesn't, log out of that one profile by name. For a profile called `admin`:

```bash
ant auth logout --profile admin
```

The command does two jobs. It revokes the profile's tokens on the server, and it deletes the stored credential. Substitute your own profile name if you signed in under a different one.